**Q: Building error handling around the Claude Code `rbac_group_default` GET. Are there endpoint-specific failures, and can I tell them apart by status?**

There are two specific codes, and status alone won't separate them. `GET /v1/organizations/claude_code/managed_settings/rbac_group_default` can return `cmek_feature_unsupported` or `cmek_key_disabled`, and both arrive with HTTP status 400. To find out which one you got, read `error.details.error_code` in the response body.

Your handler should also cover the Claude API's general HTTP errors, which any method can return. Because the Claude Code Managed Settings API is a beta for Claude Enterprise organizations only, a `404` also comes back when the `anthropic-beta: ce-claude-code-managed-settings-2026-10-06` header is missing or the organization isn't enabled for the beta.